Portfolio tracking, brand management and open-source (OSS) clearance are three `ip-legal` tasks for which Anthropic is seeking connectors. Full docket sync for portfolio tracking would come from an IP management system: Anaqua, Clarivate IPfolio, AppColl, Patrix, Alt Legal or FoundationIP. Trademark status and deadlines would come from USPTO TSDR / Trademark Status. Monitoring and answering incoming OSS tickets would need Jira, Linear or Asana. A further request is USPTO by customer number, which would return a whole portfolio's status and deadlines and not just one application at a time. All appear under "Wanted connectors" in CONNECTORS.md of Claude for Legal.